The athenaPatient MCP connector, which links Claude to an athenahealth medical record and appears on the Claude marketplace as athenahealth (beta), leaves access decisions with the user. Its listing says the user decides what information Claude can access. The permission isn't fixed once given: the user can update it or revoke it at any time.